**Q: I've worked with OAuth scopes before, so let me check something about Zoom's MCP server. Searching meetings and pulling a meeting's assets need two different scopes, correct?**

Correct. On the Zoom MCP server, each of these tools has its own server-required scope. The `search_meetings` tool requires `meeting:read:search`, and the `get_meeting_assets` tool requires `meeting:read:assets`.

The troubleshooting guide of the Zoom plugin for Claude, in anthropics/knowledge-work-plugins, lists the two as separate scope failures. If `search_meetings` fails on scope, check the token for `meeting:read:search`. If `get_meeting_assets` fails on scope, look for `meeting:read:assets`. A workflow that searches for a meeting and then retrieves its assets calls both tools, so its token needs both scopes.